# Troubleshooting: a new checkpoint carries a signature from a key you have not seen

**Situation.** A scheduled job verifies your organization's Access Transparency log (beta) through the Compliance API. The job exists to confirm, with signed checkpoints and Merkle proofs, that no Access Transparency event was removed or altered after being committed. Today it rejects the latest checkpoint because the signing key is missing from a key list it stored long ago.

**Background.** A checkpoint is a brief text document giving the log's origin, its size, and the root hash over all leaves (the log's entries). Anthropic issues one whenever the log grows, with a signature from one or more of the log's signing keys.

**Possible cause.** A planned key rotation. The verifier keys endpoint returns the public keys that sign checkpoints. In a planned rotation, the incoming key joins that list before its first signature, and the earlier keys are not removed.

**What to do.**

1. Fetch the current list from the verifier keys endpoint.
2. Check the unfamiliar key against Anthropic's published key fingerprints. A signature by a key listed there proves that the checkpoint came from Anthropic's log.
3. Verify a consistency proof from the checkpoint you saved on the previous run to the new one. It proves that the history you had already observed only grew.

**What not to do.** Do not discard your saved checkpoint to start fresh. It still verifies, because the key that signed it stays listed after a planned rotation. It is also the source of your protection: a rewritten history is caught only by comparison with checkpoints you kept.

If keys are not the cause, remember that endpoints and response shapes can change during the beta.